**Who does what in Claude for Government: a comparison by role**

Claude for Government is Anthropic's platform for federal and state agencies. Different people in an agency meet different parts of it, as Anthropic described on September 30, 2026.

| Role | What the platform offers |
|---|---|
| Agency staff | Claude works directly with desktop files, and skills, plugins and projects support memo creation, RFP (request for proposals) reviews, casework and other tasks. |
| Public sector software teams | Claude Code lets them build and modernize the software systems that underpin public services. |
| Procurement officers | They can contract directly with Anthropic and award on general-availability terms. No separate cloud-provider relationship is needed to get started. |
| Those setting up sign-in | The agency connects its own identity provider for single sign-on, through self-serve setup in the admin portal. |
| Organization administrators | They can review the audit log in which administrative actions are recorded. |
| Anthropic | Sensitive operations on its side need two-person approval. |

The roles connect through seat tiers. SCIM (System for Cross-domain Identity Management) group mappings set the rate limits, dollar caps and allowed models for each tier, so those limits follow from how groups are mapped.

Oversight reaches both parties. On the agency side, the audit log records administrative actions for organization administrators to examine. On Anthropic's side, a sensitive operation cannot go ahead on one person's approval, because two are required.